**Test cases for a claude.ai project ID helper in TypeScript**

The helper below uses plain TypeScript, with no SDK, to prepare IDs for the project tag endpoints (beta, header `ce-project-tags-2026-10-09`).

```typescript
const ID_FIELD = {
  spendCsv: "Project ID",   // column, grouped by project
  analytics: "project_id",
  compliance: "id",
} as const;

function idFromUrl(url: string): string {
  return url.split("/project/")[1].split("?")[0];
}
```

**Test 1: each source uses its own field.** Supply one record per source. The spend Export CSV has the ID in its **Project ID** column when the export is grouped by project. The Claude Enterprise Analytics API names it `project_id`, and List projects in the Compliance API names it `id`. If real Compliance API data is used, fetch it with a key separate from the tagging key, since `read:compliance_user_data` can read every chat, file, and project.

**Test 2: the query string is dropped.** For an upgraded project whose URL ends in `/project/UPGRADED_ID?x=1`, expect `UPGRADED_ID`. This manual route exists because no field links a classic project's ID to the ID of the project created by its upgrade. The three sources above are the other way to find it.

**Test 3: `chan_` values are accepted.** claude.ai has classic projects and projects in the new projects experience. For the second kind, `claude_project_id` in the tag response holds the project's `chan_` ID, so validation must allow it.

**Test 4: a known upgrade redirects the tag.** Give the caller a hand-maintained pair of classic and upgraded IDs, and assert that it picks the upgraded one for new work. New work runs in the upgraded project, and a tag applied with the classic ID after the upgrade remains on the classic project only.